**`BetaWebFetchTool20250910`**

`BetaWebFetchTool20250910` is a web fetch tool definition in the Claude API's beta Messages API. It has `type: "web_fetch_20250910"` and `name: "web_fetch"`. Its optional fields are `allowed_callers`, `allowed_domains`, `blocked_domains`, `cache_control`, `citations`, `defer_loading`, `max_content_tokens`, `max_uses`, `strict` and `url_sources`. The `citations` object contains an optional `enabled` boolean.

```json
{"type": "web_fetch_20250910", "name": "web_fetch", "citations": {"enabled": true}}
```